A benchmark decision rule, in Claude Academy's AI Fluency for Scientists (beta), states in advance how a better result on your personal benchmark will change your work. Its form is "when this item passes this reliably, I will make this change and keep this check." The course's example reads: "When this item passes three runs in a row, I will stop checking every plate and check one in five." Any check that protects patients or that a regulator requires must be kept.